**Built-in skills and custom skills compared**

Claude's Skills are organized packages of instructions, executable code and resources for specific tasks. The Claude Skills Cookbook (anthropics/claude-cookbooks) treats two kinds: those that come with Claude and those that a developer writes.

Four skills are pre-built, each known by a short ID:

| Skill | ID | What it does |
| --- | --- | --- |
| Excel | `xlsx` | Creates and manipulates workbooks with formulas, charts and formatting |
| PowerPoint | `pptx` | Generates presentations with slides, charts and transitions |
| PDF | `pdf` | Creates formatted PDF documents with text, tables and images |
| Word | `docx` | Generates Word documents with rich formatting and structure |

A built-in skill is requested by that ID. In the cookbook's Excel example, a call to `client.messages.create` with `model="claude-sonnet-5-5"` and `max_tokens=4096` passes these two arguments, the first naming the skill and the second supplying the code execution tool:

```python
container={"skills": [{"type": "anthropic", "skill_id": "xlsx", "version": "latest"}]},
tools=[{"type": "code_execution_20250825", "name": "code_execution"}],
```

A custom skill, in contrast, is a folder that the developer assembles:

```
my_skill/
├── SKILL.md           # Required: Instructions for Claude
├── scripts/           # Optional: Python/JS code
│   └── processor.py
└── resources/         # Optional: Templates, data
    └── template.xlsx
```

Only `SKILL.md`, which holds the instructions for Claude, is mandatory. The `scripts/` directory for Python or JS code and the `resources/` directory for templates and data can both be left out. The cookbook's Notebook 3, `03_skills_custom_development.ipynb`, goes further into building skills of this kind.